**Wrote a skill called `ship`. Claude Code runs something else when I type `/ship`. Why?**

That name belongs to a bundled skill, meaning one included with Claude Code. Where `/ship` is available, Claude Code doesn't load a skill or command of yours that uses any of these names:

```text
ship
ship-local
steward
```

The bundled `/ship` or `/steward` runs instead. This is an exception to the usual rule, under which an enterprise, personal, or project skill replaces a bundled skill of the same name. It covers command files in `.claude/commands/` as well as skill folders, so converting between the formats won't help. Give your skill a different name.